**Q: We're building two things on Claude, a chat assistant and a tool that answers questions about our code. Would caching the prompt help either one?**

Anthropic recommends prompt caching, which caches frequently used context between API calls, for both kinds of product.

For conversational agents, the benefit is lower cost and latency in extended conversations. Anthropic says this applies especially to conversations that carry long instructions or uploaded documents.

For coding assistants, the suggestion is to keep a summarized version of the codebase in the prompt. Anthropic says this improves autocomplete and codebase Q&A. Note that the recommendation is for a summarized version of the codebase, which then serves as the context that later requests refer back to.